A user who wants to understand a block or model switch should look up the model family in use, since Anthropic fits safeguards to what a given model can do. For example, a request that falls back from Claude Fable 5.2, Fable 5.1, or Fable 5 to an Opus model meets Opus's own safety systems and can be blocked again. The Claude Help Center therefore keeps separate articles for Fable, Opus, and Sonnet models, each titled "Why Claude switched models in your conversation with" followed by the family, such as "Opus models" or "Sonnet models."